**I put `max_turns` in my Claude Code subagent's frontmatter. It loaded with no complaints, so the setting must be fine, right?**

A clean load proves nothing here. Claude Code ignores a frontmatter field that it doesn't recognize and reports no error, so `max_turns` is being skipped silently.

Multi-word field names use camelCase and must match the defined name exactly. The field you want is `maxTurns`, which caps the number of agentic turns before the subagent stops. In the same way, the field for denying tools is `disallowedTools`, not `disallowed_tools` or `disallowed-tools`.

On Claude Code v2.1.296 or later, you can catch misspelled top-level fields by running `claude --debug` and searching the debug log for `does not recognize or apply`.